**How do I get rid of "AWS credentials expired or invalid" in Claude Code?**

It depends on whether you have set `awsAuthRefresh`, the setting that gives Claude Code a command for refreshing AWS credentials.

With `awsAuthRefresh` set, the error message names the command. Run it in another terminal, complete the browser sign-in, then retry in Claude Code. For example:

```bash
aws sso login --profile myprofile
```

Without `awsAuthRefresh`, refresh whichever AWS credential you use yourself: your SSO sign-in, access keys, API key, or proxy token.

One exception overrides both paths. If the hint says credentials are managed by this environment, the app that launched Claude Code owns them, so retry or contact your administrator.